Retrieving postal mail that LegalZoom Virtual Mail has digitized is the job of several tools available in Claude. The names point to a list of items (`list_mail_items`), a single item (`get_mail_item`), its text (`get_mail_item_text`), a PDF URL (`get_mail_item_pdf_url`), an envelope image URL (`get_mail_item_envelope_image_url`) and its history (`get_mail_item_history`). All six belong to the tool list of LZ Virtual Mail on the Claude Marketplace.